The `customer-inquiry-intake` skill of Claude for Manufacturing covers the case of a plant with no cost history. Claude is told to score the bid/no-bid recommendation on capability and dates alone, and to state that it did so. Cost history normally comes from closed work orders in the ERP (NetSuite or Infor M3), which supply comparable prior jobs. With no closed work orders there is no comparable, and with no comparable the commercial half of the judgment is missing.